**Java. Our deployed service has the Bedrock bearer token in its environment, but a small test harness needs to pass one explicitly. Can the Anthropic SDK handle both setups?**

It can, and only the backend passed to `AnthropicOkHttpClient.builder().backend(...)` changes. A bearer token authenticates with Amazon Bedrock in place of AWS credentials.

```java
// Reads AWS_BEARER_TOKEN_BEDROCK
AnthropicClient client = AnthropicOkHttpClient.builder()
    .backend(BedrockBackend.fromEnv())
    .build();

// Token and region set in code
client = AnthropicOkHttpClient.builder()
    .backend(BedrockBackend.builder()
        .apiKey("your-bearer-token")
        .region(Region.US_WEST_2)
        .build())
    .build();
```

Use the first form in the service and the second in the harness. `BedrockBackend` comes from `com.anthropic.bedrock.backends`, and `Region` comes from `software.amazon.awssdk.regions`. For Claude models numbered 4.6 or lower, pin an SDK version from before API version `2026-10-21`, since requests that send it can return a 400 error.